**I'm new to Claude Code. One of the boxes asking for my approval said "2 of 5". What is that, and did those boxes change recently?**

Those boxes are permission prompts, and the number is a count that Claude Code 2.1.286 added. A count such as "2 of 5" appears when several permission requests stack up. The same release changed how many prompts look. The fetch, skill, file read, sandbox network, Claude in Chrome, workflow script and notebook edit prompts were restyled to match the look of file edit prompts. Prompts for Bash, PowerShell and Monitor now show the command between dashed lines, which also matches file edit prompts.